Empty responses need their own check in a loop that uses async tools on the Claude Messages API. While a call answered with `status: "running"` is unfinished, Claude can end its turn with a response whose `content` has no blocks. A loop that stores every response should detect this and leave the response out of `messages`. Keeping it causes no rejection: the API accepts the empty response with the late result after it. The risk is that Claude might then call the `wait` tool and not report the result.